An overnight research agent for a chemistry-equipment retailer is moving from direct Messages API calls to Managed Agents on Claude Platform on AWS. Its developer wonders whether the move changes which models can decline a task, or whether a setting must be switched on.

Classifier refusals, where a safety check on a request or response declines it and leaves no answer or a partial one, are always on in both APIs. On Claude Platform on AWS the model list is also the same for both: Claude Fable 5.2, Claude Fable 5.1, Claude Fable 5, Claude Opus 5.6, Claude Opus 5.5, Claude Opus 5, Claude Sonnet 5.6, Claude Sonnet 5.5 and Claude Haiku 5.5.

What differs is the status. Refusals are available in the Messages API and in beta in Managed Agents. The developer can reuse the nine-model list and should mark the Managed Agents path as beta in the migration plan.